A support lead at a bicycle retailer wonders whether his Claude-based chatbot will go online for every message, or whether his team must flag which questions need fresh facts.

With the web search tool enabled on the Anthropic API, Claude makes that call. Anthropic's May 7, 2025 announcement, which launched the tool for Claude 3.7 Sonnet, the upgraded Claude 3.5 Sonnet, and Claude 3.5 Haiku, described the process. When a request would benefit from up-to-date information or specialized knowledge, Claude uses its reasoning capabilities to determine whether a search would give a more accurate response.

If searching would help, Claude takes four steps. It generates a targeted search query, retrieves relevant results, analyzes them for key information, and provides a comprehensive answer with citations back to the source material.